Your own analytical method and Anthropic's Excel Skill do not have to live in separate Claude API calls. A financial model, for instance, can draw on an uploaded DCF analysis Skill and the pre-built `xlsx` Skill together, provided the `code_execution_20250825` tool named `code_execution` is enabled. The custom Skill's ID comes from the Skills API create response. In Python, both Agent Skills go into `container["skills"]` for `client.messages.create`:

```python
dcf_skill_id = "skill_01AbCdEfGhIjKlMnOpQrStUv"

container = {
    "skills": [
        {"type": "anthropic", "skill_id": "xlsx", "version": "latest"},
        {"type": "custom", "skill_id": dcf_skill_id, "version": "latest"},
    ]
}
tools = [{"type": "code_execution_20250825", "name": "code_execution"}]
```